After a reorganization, the "Outreach" unit at Hassan's agency is now "Community Programs," and its funding comes from a different budget line. Hassan has clicked through the admin screens looking for a way to edit the workspace's title and switch what pays for it.

In Claude for Government, both changes go through Anthropic. The unit's workspace is an organization, and its funding source is a billing account, the credit and seat pool it draws on. A tenant administrator chooses the **Name** and **Billing account** in the **Add organization** section of the Organizations page at creation. Afterward, Hassan contacts Anthropic to rename the organization or to change its billing account. He would also contact Anthropic in a third case: when he is adding a new organization and the billing account he needs isn't listed.